**Q: New to async Python, so bear with me. After upgrading `anthropic` to v1, `response.parse()` on my raw response gives me a coroutine instead of a message. I did await the `create` call. Why isn't that enough?**

In v1 of the Anthropic Python SDK, the async client's `.with_raw_response` returns an `AsyncAPIResponse`, and reading its body is a separate asynchronous step. Its `parse()`, `read()`, `text()` and `json()` methods are coroutines, so each needs its own `await`:

```python
response = await client.messages.with_raw_response.create(...)
print(response.headers["request-id"])
message = await response.parse()
```

Notice that the headers line has no `await`: metadata is still plain attribute access. In 0.x, the last line was `message = response.parse()` even on the async client. On the sync client, `response.parse()` is unchanged and needs no edit.